**Briefing: scenarios and companion skills for Zoom Virtual Agent work**

**Subject.** `build-zoom-virtual-agent` is the Zoom Virtual Agent reference skill in the Zoom plugin for Claude, a partner-built plugin published in anthropics/knowledge-work-plugins. The phrases listed as its triggers are "zva", "virtual agent", "knowledge base sync" and "virtual assistant sdk".

**Scenarios.** Five high-level scenarios are named. On the web, there is a campaign launcher that carries contextual customer attributes. On mobile, there is WebView chat with a native bridge for close and handoff. A third scenario concerns external URLs and the policy of handling them in the system browser or an in-app browser. A fourth syncs a knowledge base from external systems through a custom API connector. The last is a cross-team support flow in which a bot escalates to live support with a handoff payload.

**Companion skills.** The skill chains, meaning that it works together, with four other skills in the same plugin. The oauth skill handles OAuth app setup and tokens, and rest-api covers API workflows for knowledge-base automation. Event-driven backend follow-up belongs to webhooks, while contact-center holds Contact Center app, web and mobile patterns.

**When chaining is directed.** The skill's routing guardrail gives Claude two explicit chaining conditions. A user who needs backend knowledge-base CRUD (create, read, update, delete) or automation scripts calls for both rest-api and oauth. A user who is implementing Contact Center app surfaces inside the Zoom client calls for contact-center.